**Who decides that a call runs in the background?**

The application does, one call at a time. On the Claude Messages API, a tool's definition has no setting that declares background behavior. You might treat all calls of a known slow tool alike, give the tool a few seconds and defer only if it's still busy, or hand the choice to Claude through a custom input such as `run_in_background`. In each approach, the deferral happens when the application answers with a running result (`status: "running"`), the mechanism of async tools.